**Sharing free API credits among many collaborators**

The leader of an AI safety research program with many collaborators can have Anthropic's free API credits placed in one pool and then divide them among the team as needed. After approval, Anthropic assigns the credits to one Claude Console organization ID. To arrange this, the leader creates one account that stands for the whole research program and completes the application form of the External Researcher Access Program, found at https://forms.gle/pZYC8f6qYqSKvRWn9.